A contractor named Tomás built a report showing how much each employee may spend on Claude and how much they have used so far. It worked at his first client. At his second client, whose account is a Claude Console organization, he wants to know whether the same report will run.

It will not. The report relies on List Effective Spend Limits (`GET /v1/organizations/spend_limits/effective`), a beta Claude API endpoint that is supported for Claude Enterprise organizations only, not for Claude Console organizations. The error code specific to this endpoint is `organization_type_not_supported`, returned with HTTP status 400 and found at `error.details.error_code` in the response body.

Whenever Tomás sees a 400 carrying that code, the thing to check is which type of organization the request was made for. He can offer the report to clients on Claude Enterprise and should not promise it to Claude Console clients.